Priya runs support operations at a logistics firm, and her team spends the day copying Slack threads into a separate chat window to get help drafting replies. She would like the assistant to work where the conversations already happen, and eventually to look things up in the team's issue tracker.

Claude Tag fits this goal, because it is Claude working inside a team's Slack channels. It is available on Team and Enterprise plans. Setup, which an Owner runs at `claude.ai/admin-settings/claude-tag`, does two things: it connects Claude to the Slack workspace and it turns Claude Tag on.

The issue tracker comes later. Claude receives access to other tools, such as an issue tracker or a data warehouse, after setup is finished. Priya should therefore plan two stages: pair the workspace and launch first, then give Claude access to the tools.